Companies that want AI voice agents to take real customer calls with no human on the line can have very different architectural needs, so a platform serving them has to expose many settings. More than a dozen configuration points, including audio ingestion, endpointing, tool-call structure and fallback logic, are available on Vapi, an API-native enterprise platform for building, deploying and managing voice agents. Vapi is a software startup based in North America and is the subject of a Claude customer case study.